Reusing a cached prefix that already contains advice from the advisor model needs no special handling in the Claude API. Place a `cache_control` breakpoint after the `advisor_tool_result` block in a subsequent request and it hits. The executor model always sees the advice as plaintext, so a client that got `encrypted_content` has the same caching behavior as one that got `text`. In the beta advisor tool this is called executor-side caching, and it works independently of advisor-side caching, the other of the two layers.